The scope of a CMEK key (a customer-managed encryption key, which wraps the data keys Anthropic encrypts your stored data with) is the workspace on three products: Claude Platform, Claude Platform on AWS, and Claude Models on Google Cloud (Anthropic managed). A single key is not limited to one workspace and can serve several. The set of data that the key protects also varies from product to product.